**Q: With Anthropic's example-plugin for Claude Code, do I have to trigger every piece manually, or do some parts start on their own?**

Only the slash command is something you run yourself. The usage notes in the README of the example-plugin, found in the `claude-plugins-official` repository, give its form as:

```
/example-command [args]
```

The other two pieces need no typed command. The example skill activates based on the context of the task, and so does the example MCP server, which is the plugin's external tool integration through the Model Context Protocol, configured in `.mcp.json`.